# Worked Example: Starting and Stopping Zoom Smart Summary

Consider a Windows app built on the Zoom Meeting SDK, in a meeting where Smart Summary, Zoom's AI-generated meeting summary feature, is enabled but not yet running. The code follows the Zoom plugin example in Anthropic's knowledge-work-plugins repository and belongs in a subclass of `IMeetingAICompanionSmartSummaryHelperEvent`.

The app receives `onSmartSummaryStateEnabledButNotStarted` and starts the summary itself when `IsForRequest()` is false. The example interprets true as another user's request to start.

```cpp
void onSmartSummaryStateEnabledButNotStarted(
    IMeetingStartSmartSummaryHandler* handler) override 
{
    if (handler) {
        if (handler->IsForRequest()) {
            // Request from another user to start
        } else {
            handler->StartSmartSummary();
        }
    }
}
```

Suppose instead that another user asks to start the summary. `onSmartSummaryStartRequestReceived` fires, and its handler reveals who asked and accepts a yes or a no.

```cpp
void onSmartSummaryStartRequestReceived(
    IMeetingApproveStartSmartSummaryHandler* handler) override 
{
    if (handler) {
        unsigned int requesterId = handler->GetSenderUserID();
        handler->Approve();  // or handler->Decline();
    }
}
```

A start can fail in two ways, and `onFailedToStartSmartSummary(bool bTimeout)` tells them apart. The flag is true when the request timed out and false when the host or cohost declined it.

Once the summary is active, `onSmartSummaryStateStarted` arrives with an `IMeetingStopSmartSummaryHandler*`. A user who is able to stop the summary gets a valid handler, and calling `StopSmartSummary()` on it ends the summary. For a user who can't stop it, the handler is `nullptr`, so the app must test the pointer before calling the method.